**My Claude Enterprise MCP tunnel's proxy log has a `401` on a `request completed` line. Failed test?**

A `401` before sign-in is normal. To read the test result, find the `mcp-proxy` line with your connector's hostname in `request_host`, then check `status`, which is your MCP server's response. A `200` or `202` at the time of the request means the tunnel works. If the tool call produced no line at all, or some other status, move on to finding where the request failed. For research preview tunnels in claude.ai, this reading applies only on release 3.0.0 or later.